`resourceLinks` is a key in the `tool_use_result` dict of a `UserMessage` in the Python Agent SDK. It appears when a tool on an external MCP (Model Context Protocol) server returns a result containing `resource_link` blocks, except on results from subagents. Its value is a list of dicts whose keys match the TypeScript `SDKMcpResourceLink` type. The key requires Python Agent SDK 0.2.150 or later and Claude Code v2.1.257 or later, and the CLI bundled with that SDK version satisfies the Claude Code requirement.

```python
links = (message.tool_use_result or {}).get("resourceLinks", [])
```